**Q: I'd like my Windows Zoom bot to come into the meeting with video and audio off. I believe the Meeting SDK lets me set that in the join parameters. True?**

True. The `JoinParam4WithoutLogin` structure has `isVideoOff` to start with video off and `isAudioOff` to start with audio off. The Windows Meeting SDK reference in the partner-built Zoom plugin (Anthropic's knowledge-work-plugins repository) shows five boolean options in that structure. Besides those two, `isDirectShareDesktop` shares the desktop directly, `isAudioAutoConnect` connects to audio automatically, and `isAutoRecording` starts recording automatically.

```cpp
bool isVideoOff;                    // Start with video off
bool isAudioOff;                    // Start with audio off
bool isDirectShareDesktop;          // Share desktop directly
bool isAudioAutoConnect;            // Auto-connect to audio
bool isAutoRecording;               // Auto-start recording
```